While sketching a tournament bracket tool in Java, a developer types `class MatchResult { ... }` inside `ScoreService`, planning to have Claude fill it from referees' match notes. Before going further, the declaration needs one more word.

Structured outputs make Claude's response follow a schema, and the Claude Java SDK derives that schema from a class passed to `outputConfig()`. Such classes should be declared as top-level classes or as `static` nested classes. The developer can move `MatchResult` out to the top level, or leave it in place and mark it `static`:

```java
class ScoreService {
    static class MatchResult {
        public String winner;
        public boolean forfeit;
    }

    StructuredMessageCreateParams<MatchResult> params(String note) {
        return MessageCreateParams.builder()
            .model(Model.CLAUDE_OPUS_5_6)
            .maxTokens(1024)
            .addUserMessage(note)
            .outputConfig(MatchResult.class)
            .build();
    }
}
```

Either form fits the guidance; a nested class without `static` does not.